A `tool_use` block is the part of a Claude API response that requests a tool call. The Rust Model Context Protocol (MCP) tutorial client (2026-07-28) reads three fields from each one: `name`, `id` and `input`. A missing `name` or `id` raises an error, while a missing `input` defaults to `{}`. The client executes every tool call in the response and collects the results.

```rust
for tool_use in &tool_uses {
    let name = tool_use
        .get("name")
        .and_then(Value::as_str)
        .context("tool_use block has no name")?;
    let id = tool_use
        .get("id")
        .and_then(Value::as_str)
        .context("tool_use block has no id")?;
    let input = tool_use.get("input").cloned().unwrap_or(json!({}));
```